Olivia leads a mobile team and is comparing how long Claude Code takes on a fixed set of refactoring tasks. She wants every trial run the ordinary way, without the speed option, and her current safeguard is a reminder taped to her monitor.

An environment variable is more dependable than the note. Claude Code disables fast mode when `CLAUDE_CODE_DISABLE_FAST_MODE` is set to `1`. Olivia places it under the `env` key in `~/.claude/settings.json`, creating the file if it does not exist:

```json
{
  "env": {
    "CLAUDE_CODE_DISABLE_FAST_MODE": "1"
  }
}
```

Claude Code reads the value directly from the file, so it takes effect no matter how `claude` was launched. When the comparison is over, she removes the line and relaunches, because removing a variable from the file does not unset it in a running session.